When assembling a Claude Code plugin, match each thing you want to ship to its path inside the plugin's directory. A subagent is one Markdown file in `agents/`. A skill gets its own `<name>/SKILL.md` directory under `skills/`. MCP server definitions go in `.mcp.json`, and hook configuration goes in `hooks/hooks.json`. Flat Markdown files, the older form of skills, sit in `commands/`. The manifest that names the plugin is saved as `.claude-plugin/plugin.json`. These are the locations most plugins begin with.